**Q: Our team keeps its feature flags in Unleash, and I do most of my coding in Claude Code these days. Is there anything that ties the two together?**

Yes. The Claude marketplace lists a plugin called Unleash Feature Flags, which provides Unleash feature management for Claude Code. Its skills cover the full lifecycle of a flag. They evaluate the risk of a change, create flags and wrap code behind them, plan rollouts, clean up flags that have gone stale, and migrate flags from GitLab. The plugin packages this work as two skills, `featureops` and `migrate-gitlab-flags`, and backs them with an Unleash MCP (Model Context Protocol) server that comes bundled with the plugin.